At a veterinary clinic group, receptionists paste booking details from an outside scheduling service into a chat window so that Claude can answer owners' questions. The developer who built that assistant on the Claude API wants to end the copying and learns that the scheduling company has deployed a remote MCP server. Such a server gives remote access to a service's tools through the MCP protocol.

On Claude Platform, the route to a third-party remote MCP server is the Anthropic MCP connector API. The developer reads the scheduling server's documentation, makes sure the clinic has the authentication credentials it needs, and follows the connection instructions that the scheduling company provides. One condition comes first: Anthropic advises connecting only to remote MCP servers you trust, so the developer has to settle whether this company's server earns that trust before wiring it in.